`stop-agent-on-close.yml`, a GitHub Actions workflow in Anthropic's archived riv2025-long-horizon-coding-agent-demo, has four hardcoded values that the repository's LEARNINGS.md marks "[must fix]" because they break any new deployment. The top-level `env.AWS_REGION` is `us-east-1`. The inline Python `AGENT_ARN` string contains both an account number and a region. The call `os.environ.get('AGENTCORE_AGENT_ID', ...)` falls back to the original runtime ID, even though the ID is passed as an env var. The boto3 client is created with `region_name='us-east-1'` and so ignores `env.AWS_REGION`.